**Q: ZDR and thinking with tools: eligible or not?**

Eligible, with one exception to check. Thinking across tool calls on Claude Platform, the pattern in Anthropic's inventory agent tutorial where Claude reasons between calls to a `get_record` tool and keeps its reasoning across turns, is eligible for zero data retention (ZDR).

The exception concerns the model. Restrictions apply to Covered Models, so the feature's eligibility does not settle the question for every model that supports it. Find out whether the model you plan to use is a Covered Model, and what restrictions come with that, before you treat the agent as running under ZDR.